Sender domains and subject lines are what Claude must rely on to guess an email's importance when it has no other context, and Anthropic says this handles obvious cases but misses nuance. The remedy in Anthropic's product guide is to brief Claude Cowork on the important people and projects before triage starts. One sample line reads "anything from the board or referencing a sales pipeline dashboard should escalate to me first." Per the guide, such a line separates signal from noise far more accurately than category rules do by themselves.